# Walkthrough: one streamed turn of an invoice parser with strict tools

An invoice parser calls the Claude Messages API with streaming, strict tools and a message thread (beta header `message-threads-2026-08-12`). The team wrote the loop by hand and keeps its own `history` list. Each turn is a continue request that sends only new messages and names the previous response `id`. A turn can end in three ways.

**It finishes.** `message_start` delivers the new response `id`, and the loop records it but does not use it yet. Only after `message_stop` does it send the next continue request from that `id`, because an earlier request can return a 404.

**The connection drops.** `message_stop` never arrives. The loop resends the same continue request unchanged. If the API answers `thread_already_continued` or `thread_continue_in_flight`, the loop replays: it sends all of `history`, with `system` and `tools`, in a new request with `"thread": {"type": "create"}`.

**The output never fits the schema.** On a stream this can show up as an `error` event; the stop reason for the same failure is `schema_enforcement_failed`. The API might not have stored the response. The SDK's thread helper can keep such a response, but this loop manages its own record, so it acts at once: it does not add the response to `history`, and it opens a new thread from the history without it. Continuing and waiting for a 404 is the wrong way to detect this case.

The loop therefore tells a dropped stream, which calls for a resend first, apart from a schema failure, which calls for a new thread straight away.